Lena hardened a Linux service that runs as root by trimming its privileges, and now every confined command dies with `Operation not permitted` while writing a uid map. The service calls Anthropic Sandbox Runtime (srt), where a caller with euid 0 needs `CAP_SETFCAP` in its capability bounding set. Bubblewrap's user namespace maps the caller's uid, and Linux 5.12, like older distribution kernels with the backport, lets a namespace map uid 0 only when its creator held that capability. Without it, `initialize()` also refuses to start once bubblewrap has confirmed the failure.

Docker's default set includes the capability, but `capsh --drop=cap_setfcap` or a tightened `CapabilityBoundingSet=` removes it. Lena can grant it to the calling process or run as a non-root user, to whom none of this applies.